A drone-mapping company feeds survey exports to Claude for analysis. One export weighs 620 MB, and with several crews uploading daily the developer wonders how long the stored pile can keep growing.

Two limits apply in the Files API, the Claude API's store for uploads referenced by `file_id`. A single file can be at most 500 MB, so the 620 MB export must be split or trimmed first. Total storage is 1 TB for each organization, a ceiling that all the crews share. Space can be reclaimed automatically: once a file passes its `expires_at` timestamp, its content is released from the storage quota. The developer gets that timestamp by adding the `expires_in_seconds` form field at upload, with a value from 3,600 to 7,776,000 seconds. Files uploaded without it persist until `DELETE /v1/files/{file_id}` removes them.